At most 1 GiB of uncompressed content, measured by summing `size_bytes` over the included files, goes into a ZIP of an Artifact version's files from the Compliance API's Download Code Artifact Content endpoint. No listed file exceeds 32 MiB, and included and left-out files number 21,000 or fewer when counted together. The 1 GiB sum covers `files` alone, while the count and per-file size cover both `files` and `omitted_files` in `files.json`.